**The save check on Safety Case and Transcript storage**

**Safety Case and Transcript storage**, on a workspace's Data retention page in the Claude Console, selects your bucket for those files on Claude Platform. When you save, Anthropic checks that the bucket is set up for Transcripts and Safety Cases. A refused bucket stops the whole save. The setting belongs to Enterprise Frontier Safeguards (EFS), which is in beta. If it doesn't appear while the **Enterprise Frontier Safeguards** card is selected, contact your Anthropic account team.